# How to register a sign-in app for a Claude for Government connector

In Claude for Government, a connector links Claude to a service that runs a Model Context Protocol (MCP) server. Tenant administrators and organization owners add one from **Settings > Config**, on the **Connectors** card. The **OAuth (pre-registered app)** authentication option has each member sign in through an app that you register with the server's sign-in provider ahead of time. Prepare that app as follows.

1. **Add the Claude Desktop redirect URI.** In the app's registration with your sign-in provider, list this address:

   ```
   http://127.0.0.1:53280/callback
   ```

   A registration may use a different port, or `localhost` as the host. In that case, set **Callback port** or **Callback host** in the connector wizard to the same value.

2. **Collect the identifiers.** Every pre-registered app needs its client ID. A single-tenant Microsoft Entra app also needs its tenant ID and its scope.

3. **Choose the scope with care.** Enter the scope that your server's own API expects, such as an `api://` scope for an app registered in your tenant. Avoid Microsoft Graph scopes like `Mail.Read`, which would give the connector's server access to members' Microsoft 365 data.

4. **Extend the registration for Claude Code, if its command-line tool needs the connector.** Set **Callback port** to the port you registered for Claude Desktop, then add a second redirect URI that uses the same port in place of `PORT`:

   ```
   http://localhost:PORT/callback
   ```

   With port 53280, the second entry is `http://localhost:53280/callback`.

Step 4 has one exception: a connector that has a tenant ID is not delivered to the Claude Code command-line tool. A connector for a single-tenant Microsoft Entra app, which needs a tenant ID, therefore won't reach that tool.